In process and sandbox per session are the two places a self-hosted Claude Managed Agents (beta) session can run. With in process, the worker that claims a session executes its tool calls itself, using one shared working directory. With sandbox per session, a poller launches a fresh sandbox each time it claims a session. The second option is the one for stronger isolation: a fresh filesystem, resource limits, or per-session network controls.